When Claude can't use a service in one Slack channel even though the organization has a credential for it, the credential may simply not apply to that channel. A session sees nothing that was granted somewhere unrelated, and its sandbox has no way to send a request bearing such a credential. Only four placements count: directly on the channel, on the workspace containing it, on the **Slack** page for all of Slack, or through a name-pattern channel rule. Claude Tag uses these placements to isolate credentials between channels.